`ssh -T git@<host>` is the check for whether Claude Code can clone a plugin marketplace over SSH. The command must succeed without asking for a passphrase, and the host must already be listed in `known_hosts`, because Claude Code runs SSH in batch mode. For GitHub the check is:

```shell
ssh -T git@github.com
```

After it passes with no prompt, run the marketplace add or update again.